A QA lead at an insurance company knows an old claims system will be rewritten in several phases, and she wants to see in writing how each phase will be checked against the old behavior. In the code-modernization plugin for Claude Code, that answer goes in section 6, Validation Strategy, of the Modernization Brief. The `/code-modernization:modernize-brief` command writes the brief to `analysis/$system/MODERNIZATION_BRIEF.md`, where `$system` is the system name passed to the command.

For every phase, section 6 names the combination of methods that applies, chosen from five:

- characterization tests
- contract tests
- dual-execution diff
- property-based tests
- manual UAT (user acceptance testing)

Because the choice is recorded per phase, two phases can carry different mixes. She opens the brief, goes to section 6, and reads the methods listed for each phase.